**Code review: a script that removes advisors from Claude Managed Agents**

The change under review updates several agents in Claude Managed Agents (beta) to remove their advisor, the model that the primary thread consults mid-turn. It sends one payload to every agent:

```json
{
  "multiagent": {
    "type": "multiagent_20261001",
    "advisor": {"type": "disabled"}
  }
}
```

**Comment 1: correct for agents on the newer type.** When an agent already has the `multiagent_20261001` type, this is the right update. An earlier draft simply dropped the `advisor` key, which would have done nothing to it, because an update without `advisor` keeps the one already configured. The explicit `disabled` value is needed.

**Comment 2: blocking problem for `coordinator` agents.** Some agents in the batch still use the older `coordinator` type. Sending them this block changes the type, and a change of type replaces the entire `multiagent` block. Two things follow. The `agents` list is dropped, so the roster of agents the coordinator delegates to is lost. In addition, `subagents` and `workflows` are absent from the payload, so they take their defaults, and both defaults are on. A request meant to remove one advisor would reshape the agent.

**Requested fix.** Branch on each agent's current type. Keep the payload above for `multiagent_20261001` agents. For a `coordinator` agent, send its existing `multiagent` block again, type unchanged, with the advisor entry taken out of `agents`. Where the advisor was the sole entry in that list, send this instead:

```json
{"multiagent": null}
```

Moving those agents to the newer type is a separate migration and should be its own change.